**Q: To save money, I assumed helper agents in a Claude fan-out would run at a lower effort than the coordinator. Does Anthropic's orchestration-mode example do that?**

No. In the Claude API orchestration-mode example (Python SDK), where a `Workflow` tool splits a task into parallel subtasks, subagents inherit the main loop's effort level. Each subtask becomes its own small nested agent loop, `run_subagent`, with two tools: bash for investigating and `report_findings` for handing back results. Every request it makes passes the shared constant:

```python
EFFORT = "xhigh"

# passed to client.messages.stream in run_subagent:
output_config={"effort": EFFORT},
tools=[BASH_TOOL, REPORT_TOOL],
```

Setting effort at the top level of a request this way needs no beta header. Budget accordingly: one request can spawn many subagent conversations, which multiplies token usage, so the mode is meant for work that justifies the cost.